**Whom do I ask for each analytics key?**

*I'm a data engineer with no admin rights. I need keys for both the Claude Code Analytics API and the Claude Enterprise Analytics API. Can one person issue both?*

The two keys come from two different roles, so plan on separate requests. For the Claude Enterprise Analytics API, go to your Claude Enterprise organization's primary owner. Nobody else can turn the Analytics API on or create an Analytics API key, and both actions happen in claude.ai. For the Claude Code Analytics API, ask an organization admin of your Claude Console organization, who creates a Console Admin API key in the Claude Console.